**Where `capp_` and `apc_` identifiers go in a Claude Tag request**

An identifier beginning with `capp_`, such as `capp_011CZkZjLP1cWxj5EtMmdgbq`, refers to a Claude Tag Bundle. One beginning with `apc_`, such as `apc_01SvpyRQK3nN6eH9uhRA7n1q`, refers to a credential, the secret that a Bundle holds for an outside service. Fetching a single credential through the Claude API takes one of each, passed as strings in the URL path. In the beta Get Bundle Credential endpoint, the `capp_` value is the `bundle_id` parameter and the `apc_` value is the `credential_id` parameter.